**Sanity-check my math: 10 million input tokens and 2 million output tokens on Claude Opus 5. What changes if I submit them as a batch?**

The bill is halved. At base prices, Claude Opus 5 costs $5 per million input tokens (MTok) and $25 per million output tokens, so your workload comes to $50 for input plus $50 for output, or $100. Batch API requests are 50% off the base price, and the discount covers input and output alike. The effective rates become $2.50 / MTok and $12.50 / MTok. Through the Batch API, the same tokens cost $25 for input plus $25 for output, a total of $50.